**The `type` discriminator on delete confirmations**

`type` is one of two fields, alongside `id`, in the confirmation envelope that a successful Claude Compliance API delete returns to a Claude Enterprise caller. Code should inspect it before counting the delete as confirmed. For Delete chat the value is `claude_chat_deleted`:

```json
{
  "id": "claude_chat_01H5CWunD7RpVJ5bHa8RCkja",
  "type": "claude_chat_deleted"
}
```

That string belongs to the chat endpoint only. Delete file, Delete project document, and Delete project each state their exact value in their own response schema in the API reference.